**So this is odd: my second Compliance API delete call on a project answered "nothing was deleted," yet some of its sessions seem to be missing. How can both be true?**

The message describes only the request that returned it. In the new projects experience, a 503 from `DELETE /v1/compliance/apps/projects/{project_id}` with `deletion_not_run` means that call removed nothing, but a previous request for the same project might have deleted some of its sessions. An earlier call might even have deleted the whole project.

Don't record the project as intact on the strength of that message. Check first whether the project is already gone. If content remains and you still need it deleted, contact your Anthropic representative and include the `request-id` response header.